**I want to highlight the cited passage in my UI. What exactly does Claude send back for a plain text document?**

A Claude API citation of a plain text document has the type `char_location`:

```json
{
  "type": "char_location",
  "cited_text": "The exact text being cited",
  "document_index": 0,
  "document_title": "Document Title",
  "start_char_index": 0,
  "end_char_index": 50
}
```

For highlighting, use the two character fields. `start_char_index` is 0-indexed and `end_char_index` is exclusive, so these values cover characters 0 through 49. `document_index` identifies the document, counting from 0 across all document blocks in the request. `document_title` carries the document's title, and `cited_text` holds the quoted passage itself.